Translator B is the baseline in the stress-test bakeoff of Anthropic's Claude Code Migration Kit, defined in `prompts/03-stress-test.md`. It receives a scratch directory outside the repo that contains only the `[3]` files under test, copied out. The directory is not a checkout, so the rulebook and inventory are not on disk to be found. B has a single instruction: port the files the way a fluent `[target language]` engineer would write them natively. It must never see the rulebook or learn that one exists.